**Video problems on Firefox with the Zoom Meeting SDK Web. Why, and how do I approach it?**

The Meeting SDK Web troubleshooting guide in the partner-built Zoom plugin (anthropics/knowledge-work-plugins) attributes video issues on Firefox to the browser's WebRTC implementation, which differs from the one other browsers use. Its recommended approach is to test in Chrome first and then adapt the integration for Firefox. That matches the guide's general diagnostic workflow, whose last step is to test in Chrome or Edge first because it regards them as the most compatible browsers for the SDK.